Ten code reviews in Claude Managed Agents can share a single definition of the reviewer. The name, the model (for example `"claude-opus-5-6"`), the system prompt and the tools are stored once on a versioned agent object, and each review runs as a session that cites the agent's ID. The agent has to exist first, because a session is meaningless without it. In the TypeScript SDK the definition goes to `client.beta.agents.create()`, and each run starts with `client.beta.sessions.create()`.